Priyanka leads a four-person marketing team on a claude.ai Team workspace. The company is switching to Claude Desktop on third-party (3P), the mode in which the app uses the organization's own inference provider, and she offers to bring everyone's history across in one go from her account.

The claude.ai import in Claude Desktop on 3P can't do that. An export holds only the conversations, projects, and memory of the person who makes it, and content that belongs to other workspace members is left out. Each of the four colleagues runs the import wizard for their own history, either with **Sign in to claude.ai…** or by choosing a downloaded export file.

Two settings come first. The administrator sets `claudeAiImport` with `enabled` set to `true` in the managed configuration, and a workspace owner enables member data export, which is off by default on Team and Enterprise workspaces.